**Can I tell my agent in its prompt to retry whenever a memory write hits a conflict error? This is Claude Managed Agents with a self-hosted sandbox.**

That instruction would never trigger, because the agent receives no conflict error. A conflict occurs when the agent changes a memory file that was also changed remotely since the worker's last sync. The `write` or `edit` call still succeeds, and nothing in the tool result signals a problem. Later, at the next sync, the `EnvironmentWorker` replaces the local file with the memory store's version and logs a warning on its own side.

The recovery path is a fresh read. The agent can `read` the file again, see that its change is missing from the store's version, and apply the change a second time.